**Q: I already said yes to bidding and told it "same as last time." That should be enough for rfq-to-quote to price the line, shouldn't it?**

No. The `rfq-to-quote` skill in Anthropic's Claude for Manufacturing plugin treats neither a Gate 2 yes (the bid/no-bid confirmation) nor "same as last time" as a Gate 3 yes, which is the design confirmation at step 8. Claude is told to compute no hour or price for a line until that yes arrives, or until the estimator gives an override that the record keeps. The turn that shows the operation list does not also price it. Once given, the yes is recorded with its lines and revision in the intake form's `gates_passed`, and it does not carry over to a later drawing revision.